**`let contact: Value = response.parse_output()?;` line by line**

This statement from the Claude Rust SDK follows a Messages call that used structured outputs, meaning a JSON schema was sent so that Claude's reply conforms to it. `parse_output()` is called on the response, and the `Value` annotation names the destination, a `serde_json::Value`.

```rust
let response = client.messages().create(params).await?;

let contact: Value = response.parse_output()?;
println!("{contact:#}");
```

The `{contact:#}` format string prints the value as indented JSON. For a request to Claude Opus 5.6 with a four-field contact schema, the printed text was:

```json
{
  "name": "John Smith",
  "email": "john@example.com",
  "plan_interest": "Enterprise",
  "demo_requested": true
}
```